**Showing your own line in place of the Claude Code spinner**

While Claude works, a Claude Code mod can display `Claude has made 2 tool calls` where the animated spinner would be. Its JavaScript `ui.render` hook filters on `{ component: 'Spinner' }`, gets `Text` from `$.ui.resolve(e)`, and uses a `calls` counter maintained by a separate hook. Full replacement of a site that Claude Code draws (not possible for the `AskUserQuestion` dialog) comes from two things: returning the mod's own tree and never calling `next`.

```javascript
return Text({ children: ['Claude has made ' + calls + ' tool calls'] })
```